Lucía builds a story-drafting tool for a small publisher. She wants to try `claude-fable-5` and `claude-mythos-5`, and she also wants declined requests handled on the server instead of in her own retry loop. Her project is in C# and is pinned to version 0.6.0 of `Anthropic.Foundry`, the Foundry package of the Anthropic C# SDK.

Both needs point to the next release. Version 0.7.0 of `Anthropic.Foundry`, released on 2026-06-09, added support for `claude-mythos-5` and `claude-fable-5`, together with support for server-side fallbacks on refusal, meaning fallback handling performed on the server when a request is refused. Lucía's first step is to raise her pin from 0.6.0 to 0.7.0. For API providers that do not support server-side fallbacks, the same release added a client-side fallbacks middleware.